An entry in a Claude Code marketplace (a plugin catalog) uses a source type, such as `github`, `npm`, or `archive`, and your version of Claude Code has to be able to fetch that type. When it can't, the fix is to update Claude Code and run the install once more. The error in that situation reads `This plugin uses a source type your Claude Code version does not support`.